**Q: My old habit is to give an agent every tool in case it comes in handy. Fine to do that with web access on Claude Managed Agents?**

Drop the habit for the web tools. Set `enabled: true` on one only when the job names something that needs it: `web_search` for finding pages, `web_fetch` for reading a URL. A job being broad or open-ended does not count as such a need, so leave both off then.

An agent that reads changelog URLs you hand it needs just one:

```yaml
configs: [{name: web_fetch, enabled: true}, {name: web_search, enabled: false}]
```

If you know the sites beforehand, add them to that tool's `allowed_domains`. When the environment uses `limited` networking, list them in the environment's `allowed_hosts` too, keeping in mind that this also makes them reachable from the sandbox.